Suppose a repository sync delivers a new version of a plugin to a Claude Enterprise organization. Claude checks that version for signs of misuse, and the check reaches the skills and hooks inside the plugin. The same happens to each new version of a skill or plugin placed in the organization's library, regardless of the person who added it. Both cases fall under skill and plugin security scanning.